Non-US data storage makes additions to a Claude Tag Bundle fail permanently through the Claude Tag API, a beta for Claude Enterprise organizations only. For a Claude organization that stores its data outside the US, a request that adds returns `503`, and it does so on every try, so a retry loop never succeeds. The same organization is allowed to send requests that only remove.